# Design note: SDK version for a tool-using research agent in Go

**Goal.** A Go service built on the Anthropic Go SDK (anthropic-sdk-go) lets Claude fetch web pages, run code, edit text and receive material back from custom tools. This note sets the minimum SDK version.

**Tool loop.** Version 1.26.0 (2026-02-19) added `BetaToolRunner` for automatic tool use loops, and the design uses it in place of a hand-written loop. That release also added top-level cache control, known as automatic caching.

**Versioned tools.** These tools carry a date in their identifiers, and each arrived in its own release:

| Tool identifier | SDK version | Release date |
|---|---|---|
| `text_editor_20250429` | 1.3.0 | 2025-06-03 |
| `text_editor_20250728` | 1.7.0 | 2025-08-05 |
| `code-execution-2025-08-26` | 1.10.0 | 2025-09-02 |
| `web_fetch_20250910` | 1.12.0 | 2025-09-10 |

**Content types.** Support for search result content blocks was added in 1.5.0 (2025-07-03) and appeared again in 1.8.0 (2025-08-08). Documents in tool results came in 1.11.0 (2025-09-05).

**Alternative considered.** Support for Claude Managed Agents was added in 1.33.0 on 2026-04-08, and the advisor tool followed as a beta in 1.34.0 on 2026-04-09. Neither is in the first milestone.

**Decision.** The minimum is 1.26.0, since `BetaToolRunner` is the most recent requirement and every tool and content type above was added earlier. Adopting Claude Managed Agents would raise the minimum to 1.33.0, and adopting the beta advisor tool would raise it to 1.34.0.